Guests at a boutique hotel text a concierge bot for the length of an evening. Its developer wants later texts to travel without the earlier ones and wonders whether some setup call must come first.

None is needed with message threads, a beta feature of the Claude Messages API. The first request is the one the bot already sends: the full conversation, `system` and, if it has any, `tools`. The developer adds `"thread": {"type": "create"}` and the beta header. In Python:

```python
client = anthropic.Anthropic()

first = client.beta.messages.create(
    model="claude-opus-5-6",
    max_tokens=1024,
    system="You are a hotel concierge. Keep replies short.",
    messages=[{"role": "user", "content": "Where can we eat nearby tonight?"}],
    thread={"type": "create"},
    betas=["message-threads-2026-08-12"],
)
```

The API stores the conversation, Claude's reply included, under the response `id`. The bot saves `first.id` to continue on the next turn. Storage is best-effort, so the bot also keeps the messages.